Surveys sent after a support interaction are a common way to learn how happy customers are with the support process, and good ticket routing helps raise those results. A team routing tickets with Claude should target 90 percent or higher, a level that top performers often exceed by reaching at least 95 percent. These survey-based figures are customer satisfaction scores, abbreviated CSAT.